`server_tool_use` and `mcp_tool_use` blocks are the two to inspect when a Claude API response has `stop_reason: "tool_use"`. The first records a call to an Anthropic-run tool, and the second comes from the MCP connector. Either one is unfinished if its `id` has no matching result block in that response, and no other marker indicates this state. A call whose result block is already present is complete and needs nothing from the developer.